At most one credential setting may hold a real value on a C# v13 or Java v3 client for the Claude API. A `null` is not a real value in either Anthropic SDK, and an empty `Optional` is not one in Java. That is why replacing a credential in self-built C# `ClientOptions` begins with nulling the old one. The competing settings are `ApiKey`, `AuthToken` and `ClientOptions.Credentials` in C#. In Java they are `apiKey`, `authToken` and `configurationProvider`, found on the builders of `AnthropicOkHttpClient`, `AnthropicOkHttpClientAsync` and `AnthropicBackend`.

```java
AnthropicClient client = AnthropicOkHttpClient.builder()
    .apiKey(apiKey)
    .build();
```